**Q: MCP URL mode elicitation: what's it actually for?**

It is for sensitive interactions that form mode elicitation cannot handle. Elicitation is how a Model Context Protocol (MCP) server asks the user for input: form mode collects the data through the MCP client, while URL mode sends the user to a trusted URL in their browser.

SEP-1036, the proposal created on 2025-07-22 that introduced URL mode, gives three example uses:

- gathering sensitive credentials
- performing OAuth flows for external, third-party authorization
- handling payments

In each case the sensitive data is not exposed to the MCP client, because the interaction takes place in the browser. SEP-1036 is a Final, historical record, and the current MCP specification holds the authoritative requirements.